The `sleep 1` line sits between opening the stream and sending the first message in the `ant` CLI's interactive loop for Claude Managed Agents sessions (beta). Its job is to give the connection time to establish. `ant beta:sessions:events stream` prints nothing when it connects, which leaves the script no signal to wait for, and an event sent too soon can still be missed. `$SID` holds the session ID:

```sh
exec {stream}< <(ant beta:sessions:events stream --session-id "$SID" \
  --transform '{type,text:content.#(type=="text").text,err:error.message}' --format jsonl)
sleep 1
```

`ant beta:sessions:events send` runs after this pause.